Ferran is writing automation around the helper agents, called subagents, that Claude Code launches. He wants his code to react when a helper begins, to identify which helper finished and where its transcript is, and to tell tool calls apart.

Two consecutive releases supplied the parts. Claude Code 2.0.42 added `agent_id` and `agent_transcript_path` fields to `SubagentStop` hooks. Claude Code 2.0.43 then added the `SubagentStart` hook event, along with a `tool_use_id` field on the `PreToolUseHookInput` and `PostToolUseHookInput` types.

For the agent definitions themselves, 2.0.43 added a `permissionMode` field for custom agents and a skills frontmatter field that declares skills to auto-load for subagents. Ferran uses `SubagentStart` for beginnings, the two `SubagentStop` fields for endings, and `tool_use_id` for tool calls.